**Three Messages API options missing from the agent toolset**

`max_uses`, `citations`, and `cache_control` are Messages API web tool options that are not available on the agent toolset of Claude Managed Agents (beta). The Java and PHP names `maxUses` and `cacheControl`, and the C# and Go names `MaxUses`, `Citations` and `CacheControl`, refer to those same unavailable options. Besides `enabled` and `permission_policy`, the toolset's web entries accept `allowed_domains` and `blocked_domains` on both tools, `max_content_tokens` on `web_fetch`, and `user_location` on `web_search`.